Two IDs are what connect a new Claude Managed Agents (beta) session to its agent and to the environment it uses. Both resources are created beforehand, and their IDs are passed in when the session starts. Note the asymmetric property names in the Anthropic C# SDK: the agent's ID goes in `Agent`, while the environment's ID goes in `EnvironmentID`. Import `Anthropic.Models.Beta.Sessions` for the session types and call `client.Beta.Sessions.Create`.

```csharp
using Anthropic.Models.Beta.Sessions;

var session = await client.Beta.Sessions.Create(new() { Agent = agent.ID, EnvironmentID = environment.ID });
Console.WriteLine(session.ID);
```